**Writing type definitions. Why does a web fetch result seem to have `content` inside `content`?**

There really are two levels. In a successful `web_fetch_tool_result` block from Claude's web fetch tool, the outer `content` is a `web_fetch_result` object with `url`, `retrieved_at` and its own `content`, which is a `document`. For a text page, the outer object looks like this:

```json
{
  "type": "web_fetch_result",
  "url": "https://example.com/article",
  "content": {
    "type": "document",
    "source": {
      "type": "text",
      "media_type": "text/plain",
      "data": "Full text content of the article..."
    },
    "title": "Article Title",
    "citations": { "enabled": true }
  },
  "retrieved_at": "2025-08-25T10:30:00Z"
}
```

The page's text is in `source.data`. Allow for variants: PDFs use a `base64` source with `application/pdf`, and failures use the type `web_fetch_tool_result_error`.